**Writing an integration test for refusal retries. Which field do I assert on?**

*I looked in `stop_details` on the second response and found nothing about the discount.*

You're looking in the place where the token is issued, not where the result is reported. In the fallback credit beta on the Claude Messages API (`fallback-credit-2026-07-01`), the refusal hands you `fallback_credit_token` in its `stop_details`. The outcome appears on the retry's response, under `usage.fallback_credit`. A successful redemption contains this inside `usage`:

```json
"fallback_credit": { "status": { "type": "redeemed" } }
```

So the assertion is that `usage.fallback_credit.status.type` equals `"redeemed"`. That value means the retry on the fallback model received the credit, with the part that the first model read from its cache billed at the read price.